After the bell, a third-grade teacher holds a stack of student answers to the day's final question and needs a way to divide them up. Lesson plans made with Anthropic's `k12-lesson-plan-creation` skill, one of the agent skills included with Claude for Teachers, come with a fixed scheme for this. The skill's English language arts reference, in the GitHub repository anthropics/k12-teacher-skills, has exit ticket responses sorted into three buckets: Got it, Almost there and Needs re-teaching.

The exit ticket is the single item that ends the lesson, aimed at the hardest inference or application in the standard. In grade 3 it is a text-dependent question requiring evidence. The teacher reads each answer against the sort criteria, which sit in the lesson plan right after the ticket, and places it in one of the three buckets.